Gideon manages Claude settings centrally for an engineering department. He had written his own environment entries for the automatic safety check and listed nothing else. His teams use Claude Desktop and an in-house Agent SDK app, and he assumed the built-in entries still applied there.

The list is the managed `autoMode.environment` setting for auto mode. Claude Code 2.1.326 (November 16, 2026) changed a managed list without `"$defaults"` to replace every built-in entry in Claude Desktop and Agent SDK apps too. Gideon's list therefore drops all the built-in entries in those apps.

He has two fixes. The first is to add this entry to the list alongside his own:

```
"$defaults"
```

The second is to copy the built-in sensitive-target entries into his list by hand.